Six fields describe each reporting category that a Claude Enterprise organization has set up for labeling claude.ai projects: `type`, `id`, `key`, `allow_any_value`, `created_at` and `archived_at`. For a category named `team`, they look like this:

```json
{"type": "project_tag_key", "id": "tkey_011CBw5RtN2mKq8sHbYx3LdZ", "key": "team", "allow_any_value": true, "created_at": "2026-11-12T16:40:09Z", "archived_at": null}
```

Such objects are tag keys. They appear as the elements of `data`, alongside a top-level `next_page` field, in the response to the beta List Project Tag Keys request.